**Tool search: built for discovery**

The tool search tool lets Claude locate what it needs in a large library of tools by itself, without every definition being loaded into the context window. Its purpose is discovery. A neighbouring Claude API feature, mid-conversation tool changes (beta), serves control instead: the application concludes that the tool set is now different and states this explicitly with `tool_addition` or `tool_removal` blocks. Typical triggers are a mode switch, a resource that has become available, or a capability to revoke.